**Q: I'm planning an app as a Claude artifact that calls a third-party service and saves each user's progress. Were there limits at launch that would get in the way?**

Both parts of that plan ran into limits as of the announcement. Anthropic's July 25, 2025 article on Claude-powered artifacts, apps in the Claude app that interact with Claude through an API, listed three current limitations. The first was "No external API calls (yet)," which ruled out calling a third-party service. The second was no persistent storage, which affects saving progress. The third was that artifacts were limited to a text-based completion API. These were the limitations Anthropic stated on that date.